**Q: Our admins see more tools than regular users on our MCP server. If lists can't depend on the connection anymore, is that setup dead?**

It is still allowed. SEP-2567 (created 2026-03-11) removes the session and the connection as scopes that `tools/list`, `resources/list` and `prompts/list` results can depend on, but it does not stop a Model Context Protocol server from varying a list by the authorization presented on the request. Credentials are carried on each request, so returning different tool sets to different principals or scopes relies on per-request input, not connection state. Base the admin-versus-user decision on the credentials of the `tools/list` request itself. What the SEP rules out is varying the list per-connection or as a side effect of other requests.